**Invalid request header value (Claude Code)**

The invalid request header value error in Claude Code reports that a value headed for an HTTP request header holds a character that headers can't carry. Three kinds of character trigger it: a line break, a NUL byte, and any character above `U+00FF`, such as a curly quote or a zero-width space. Claude Code halts the request before anything is sent, and its message names the variable or setting that needs fixing. The check covers requests to the Claude API made directly or through an LLM gateway.